# Questions and Answers on the Skills in the Parallel Plugin for Claude

**What ships with the plugin?**
Parallel's Claude marketplace listing shows `parallel-subagent` together with six skills: `parallel-api`, `migrate-to-parallel`, `parallel-decide`, `parallel-deep-research`, `parallel-data-enrichment` and `parallel-cli-setup`.

**Which providers can an application be migrated away from?**
The `migrate-to-parallel` skill names four: Exa, Tavily, Perplexity and Firecrawl. It moves their web-data integrations to whichever Parallel products are appropriate. The migration is meant to be complete, and the application's behavior is meant to be preserved.

**What does the Parallel API include, and how is it called?**
According to the `parallel-api` skill, the API spans Search, Extract, Responses, Task, Decisions and Monitor. Developers building apps and agents on it can use REST or the `parallel-web` SDKs for Python and TypeScript.

**What kinds of answers does `parallel-decide` give?**
Three kinds of request fit this skill. A user may ask for a yes/no probability, for a choice among options that have been named, or for a score on an ordered scale. In each case the decision is backed by the Parallel command-line tool (CLI) and grounded in current web evidence.

**How do `parallel-api` and `parallel-decide` differ?**
The first helps a developer build software on the Parallel API, with Decisions as one of its six listed parts. The second responds to a user's own request for a probability, choice or score through the CLI.